Claude.ai connectors that aren't connected in claude.ai can be connected only from claude.ai settings, so Claude Code leaves them out when it tells you at launch about Model Context Protocol (MCP) servers awaiting sign-in. Versions before v2.1.218 included them in the count. The count covers just the configured servers whose sign-in you can complete from Claude Code, and it reaches you without a visit to `/mcp`, through the startup notice.